**What still runs under `dontAsk` with an allow list**

`permissionMode: "dontAsk"` combined with `allowedTools` locks down a TypeScript Claude Agent SDK agent, but it denies only calls that would prompt. Calls that need no approval in `default` mode run whether or not they are listed. These include read-only Bash commands, tools like `Agent` that don't ask before running, and file reads inside the working directories. Hiding a built-in tool entirely takes its bare name in `disallowedTools`:

```typescript
const options = {
  allowedTools: ["Read", "Glob", "Grep"],
  disallowedTools: ["Bash"],
  permissionMode: "dontAsk" as const
};
```